The website of a public library is being redesigned on a side branch called `redesign`. A developer asks an agent to check the new pages for missing alt text, yet its report describes the old layout.

The agent was given the wrong code because the request never said which code to use. A Claude Managed Agents (beta) session mounts a repository through a `github_repository` resource, and with no `checkout` field it uses the repository's default branch. `checkout` takes one of two shapes: `{type: "branch", name: "..."}` for a branch, or `{type: "commit", sha: "..."}` for one commit.

```json
"resources": [
  {
    "type": "github_repository",
    "url": "https://github.com/owner/repo",
    "authorization_token": "ghp_...",
    "checkout": { "type": "branch", "name": "redesign" }
  }
]
```

This array goes in the body passed to `client.beta.sessions.create` (Python or TypeScript). Both `url` and `authorization_token` are required.